**How to Complete Section 6.1.1 for a Device Study**

These steps follow Section 6.1.1, Study Intervention Description, of the FDA Clinical Protocol Template, an asset of the clinical-trial-protocol skill in Anthropic's anthropics/healthcare repository. They cover a trial in which the study intervention is a medical device.

1. State the device's commercial status. Indicate whether it is commercially available and whether it is being used in accordance with approved labeling.

2. Note whether any modifications have been performed on the device for the study.

3. Record the three items that the template lists for device studies without an "if applicable" qualifier: the device size or sizes, the device model or models, and a description of each component.

4. Add the items marked "if applicable" when they fit the device. These are the device settings and programming, the duration of implant or exposure, and the frequency of exposure.

5. Check the risk determination. A study conducted under an Investigational Device Exemption (IDE) may be determined to be non-significant risk, so that only abbreviated IDE requirements apply. When that is the case, write the justification in Section 6.1.1.

6. Compare the indications under investigation with the device's regulatory status. If the device has not been approved or cleared for the indications that the protocol is designed to investigate, a summary or report of test validation studies should accompany the protocol.

Steps 5 and 6 place their material differently. The non-significant risk justification is text within Section 6.1.1, whereas the validation summary or report travels alongside the protocol.